Some ticket routing problems go beyond simple labeling. The list of possible intents may be very long, the right label may depend on specialist knowledge, or reaching it may take complex reasoning. When any of these describes the workload, a developer building on the Claude API may move from Claude Haiku 5.5 (`claude-haiku-5-5`) to the larger Claude Sonnet model.